**Design note: what Enterprise Admin Console settings can run, receive, and block for Claude Code**

An organization that manages Claude Code from the Enterprise Admin Console should know which settings execute something on developers' computers and which ones route credentials elsewhere.

**Commands.** In the JSON on the **Claude Code** page, `hooks` and `statusLine` are the two settings that run commands, and developers aren't asked before they run. Previously saved values become active as soon as a computer has Claude Code 2.1.336 or later. The audit therefore covers both that page and the policy of each group.

**Prompts and request credentials.** Filling in **Bedrock base URL**, or the equivalent field for another cloud provider, makes that address the destination of model requests. Its operator gets developers' prompts along with the item that signs each request, which is an AWS signature and session token, a Google Cloud or Azure token, or a token from the **Helper script** or identity provider. A developer's own cloud sign-in can be its origin. Releases before 2.1.336 fall back on the computer's provider and don't start without one.

**In-app cloud sign-in.** Where Claude Code signs developers in to the cloud provider itself, their own cloud credentials stop signing model requests, and prompts are refused until they use `/login`. For in-app Workforce Identity or Entra ID sign-in, setting **Collector authentication** to **Reuse the inference credential** means the OpenTelemetry collector receives the developer's access token too.

**Plugin marketplaces.** In Claude Desktop 20.24353.0 or later, `strictKnownMarketplaces` and `blockedMarketplaces` block the adding of a marketplace that they don't allow. They are not a cleanup tool: an earlier marketplace remains and its plugins run in the Claude tab, while Code sessions on the computer skip them. A computer's managed settings can substitute their own lists in the Code tab.